The `vault_ids` array is the session's half of MCP access in Claude Managed Agents (beta). The agent, created earlier, lists each MCP server's URL in `mcp_servers:` without any authentication. A vault is the object that stores credentials, and `vault_ids` attaches one or more vaults when the Ruby SDK creates a session. Whichever vaults are attached have to contain credentials for the same MCP server URLs that the agent declares.

```ruby
session = client.beta.sessions.create(
  agent: agent.id,
  environment_id: environment.id,
  vault_ids: [vault.id]
)
```